**What to type for commits, branches, pull requests and paths in a Claude Code review**

Each kind of code you might want Claude Code to check for bugs has its own form of the review command. For a pull request, give its number: `/code-review 1234`. For a directory or file, give the path: `/code-review src/auth`. One commit with hash `abc1234` is written `/code-review abc1234^..abc1234`, and the last 15 commits are `/code-review HEAD~15..HEAD`. Comparing a branch with another uses three dots, as in `/code-review main...my-feature`. The text after the command in each case is the review target.